**`memory_store` in the Claude API**

A `memory_store` is a named container that holds agent memories, and each one is scoped to a workspace. It belongs to the beta memory store endpoints of the Claude API, which represent it as a `BetaManagedAgentsMemoryStore` object. An agent gets access to a store when the store is attached to a session through `resources[]`. Attaching it mounts the store as a directory, and the agent can both read from and write to that directory.